# Decision guide: `claude` isn't found, so what do you do next?

Answer these questions in order when a terminal can't find Claude Code. PATH is the list of folders that your shell searches for programs.

**Did you install only the VS Code extension?** Run the standalone Claude Code install. The extension keeps a private CLI copy in its own directory for its chat panel. It neither adds that copy to PATH nor creates `~/.local/bin/claude`.

**Is the installer's output still on screen?** After `Added to PATH`, the PATH update is done, so take the step on the `Next:` line, which may be opening a new terminal. After `Setup notes:`, apply the fix shown with `Native installation exists but ~/.local/bin is not in your PATH.` on macOS and Linux, or `Native installation exists but C:\Users\you\.local\bin is not in your PATH.` on Windows.

**Did you install before v2.1.361?** Those installers did not touch PATH, and updates won't repair it. Rerun the install command, choosing the one for your channel or version if you want to stay on it. This does not apply to the setups where you add Claude Code to PATH yourself.

**Is the program on disk (macOS/Linux)?**

```bash
ls -la ~/.local/bin/claude
```

`No such file or directory` means there is no native install. Install Claude Code, or check for conflicting installations if you used npm, Homebrew or a Linux package manager. A file listing means you can continue.

**Is its folder in PATH (macOS/Linux)?**

```bash
echo $PATH | tr ':' '\n' | grep -Fx "$HOME/.local/bin"
```

If it prints `/Users/you/.local/bin` or `/home/you/.local/bin`, check for conflicting installations. With no output, add `~/.local/bin` to PATH.